A CLI inside a Claude Managed Agents (beta) sandbox expects to find `NOTION_API_KEY` in its environment, yet the agent should never see the key itself. The Python code below registers the key in an existing vault, restricts it to `api.notion.com` and to headers, then checks what the platform resolved. The call that does this is `client.beta.vaults.credentials.create`. Environment variable credentials are not yet available with self-hosted sandboxes.

```python
env_credential = client.beta.vaults.credentials.create(
    vault_id=vault.id,
    display_name="Notion API key for sandbox",
    auth={
        "type": "environment_variable",
        "secret_name": "NOTION_API_KEY",
        "secret_value": "ntn_your-secret-here",
        "networking": {"type": "limited", "allowed_hosts": ["api.notion.com"]},
        "injection_location": {"header": True},
    },
)
if env_credential.auth.type == "environment_variable":
    location = env_credential.auth.injection_location
    print(location.header, location.body)  # True False
```